One Haiku, two Sonnets, and one Opus, specifically Claude Haiku 5.5, Claude Sonnet 5.5, Claude Sonnet 5.6, and Claude Opus 5.5, form the entire selection on one platform for carrying valid thinking past an API-written summary. Every Fable model and every Mythos model is missing from that selection. The feature is compaction and preserved thinking, in beta on the Messages API, and the platform with this four-model list is Microsoft Foundry (hosted on Azure).